# Auto mode lists in Claude Code's HIPAA settings example

Anthropic's anthropics/claude-code repository on GitHub includes `settings-hipaa.json`, a sample that an organization deploys as `managed-settings.json` to limit how session content can leave a developer's computer. Its README, `examples/settings/README-hipaa.md`, states that Claude Code sessions start in Manual mode when the HIPAA configuration is applied. Auto mode, in which a classifier reviews actions in place of a person, stays available.

The sample's `autoMode` key keeps the built-in auto mode rules in force. It does this by pinning the value `"$defaults"` in three lists: `environment`, `soft_deny`, and `hard_deny`. With the pin in place, a list that a developer writes is added to the built-in entries and cannot replace them.

The README names limits to the pin. In `environment`, it preserves the built-in sensitivity entries, but it places no limit on what the data exfiltration rule trusts. A developer's own `environment` entries are still added, and the rule treats any repositories, domains, and buckets listed there as trusted. A second limit concerns `soft_deny`: a developer's `allow` entry can still override an entry in that list. For that reason the README says that anything which must always be blocked belongs in `permissions.deny`.

One more setting, `classifyAllShell`, has no effect in the sample as shipped. It changes nothing until the organization adds managed allow rules.

The README describes these files as a recommended starting point. The deploying organization is responsible for deciding what its environment needs and for confirming that its configuration meets those needs.